**Reference: Spend Limits API endpoints and SDK namespaces**

The Spend Limits API for Claude Enterprise organizations has eight endpoints, divided evenly between two resources.

The *spend limits* resource reads each member's effective limit (the one that applies after inheritance) and period-to-date spend, and it sets or clears a per-user override:

- `GET /v1/organizations/spend_limits/effective`
- `GET /v1/organizations/spend_limits/{spend_limit_id}`
- `POST /v1/organizations/spend_limits`
- `DELETE /v1/organizations/spend_limits/{spend_limit_id}`

The *spend limit increase requests* resource lists what members have asked for, with the context an admin needs to decide, and approves or denies each request:

- `GET /v1/organizations/spend_limit_increase_requests`
- `GET /v1/organizations/spend_limit_increase_requests/{id}`
- `POST /v1/organizations/spend_limit_increase_requests/{id}/approve`
- `POST /v1/organizations/spend_limit_increase_requests/{id}/deny`

Raw HTTP callers, such as cURL users, supply two headers: `x-api-key` with the Enterprise Admin API key, and `anthropic-version`. The SDKs and the `ant` CLI attach `anthropic-version` without being asked.

Every SDK places the endpoints in its beta namespace, with spelling that follows the language:

| Client | Entry point |
| --- | --- |
| Python | `client.beta.organization.spend_limits` |
| TypeScript | `client.beta.organization.spendLimits` |
| C#, Go | `client.Beta.Organization.SpendLimits` |
| Java | `client.beta().organization().spendLimits()` |
| PHP | `$client->beta->organization->spendLimits` |
| Rust | `client.beta().organization().spend_limits()` |
| `ant` CLI | `ant beta:organization:spend-limits` |

List calls through an SDK or the CLI follow pagination automatically as you move through the results. A `limit` value therefore controls how many items arrive per page, and it does not cap the total.